Response files in `review-responses/` are picked up on a schedule, and Anthropic asks you to allow a day for that. These files are your team's JSON answers to Safety Cases, the investigation requests that Anthropic writes to your Case bucket in Enterprise Frontier Safeguards (beta). During the first day after you write one, the Safety Case file can still show `status.type` as `open` with nothing wrong. Anthropic may simply not have checked the prefix yet.